Fatima works on her translation-agency portal only on weekends. She wants the decisions she made last Saturday to be in front of Claude Code next Saturday.

`CLAUDE.md` files serve that purpose. They are markdown files that act as project-level instructions for Claude Code, holding context and instructions specific to one project. The Agent SDK reads them automatically when it runs in a directory. Anthropic's Founder's Playbook for AI-native startups describes them as, functionally, persistent "memory" for a project.

The playbook recommends using `CLAUDE.md` as the architectural context document: the principles that govern the build, the dependencies to avoid and the tradeoffs accepted. Without such context, it says, each session starts from scratch and Claude Code has to infer its own structural assumptions. Fatima would record her portal's architectural decisions in `CLAUDE.md` and update the file at the end of each session.